A research assistant shows a running commentary while it works, with lines like "Checking the second report now" between searches. After the move from Claude Opus 5 to `claude-fable-5-2`, the commentary panel goes quiet even though the searches still run.

The narration has changed block type. Claude Opus 5 returns text written between tool calls as `text` blocks. Claude Fable 5.2 returns it as progress-update `thinking` blocks, with at most one before each tool call, so a panel that reads only `text` blocks misses it.

The `thinking.display` setting in the Messages API request brings it back. The value `"updates"`, which is in beta, delivers the progress updates as text while reasoning stays hidden. The value `"summarized"` delivers both. With either choice, the interface should render the non-empty `thinking` blocks that sit between `tool_use` blocks. A panel meant only for status lines fits `"updates"`.